A self-hosted worker in Claude Managed Agents (beta) can serve as the MCP client for a Model Context Protocol server on your network, forwarding custom tool calls from inside the sandbox. The MCP session links the sandbox and the internal server. Anthropic is not a party to that connection, but it does receive:

- the tool definitions you declare on the agent,
- the input of every call,
- the result the worker posts back.